The choir director who used a sheet-music app's assistant has retired, and the set of tool logins created for her is no longer in use. The app's developer wants to shelve it as part of the account-closing routine. In Claude Managed Agents (beta), that set of logins is a vault, a container of credentials for MCP servers (external tool servers), and the PHP SDK has an `archive` method on the vaults resource:

```php
$client->beta->vaults->archive($vault->id);
```

The vault's ID, a string like "vlt_01ABC..." returned by `$client->beta->vaults->create`, is passed as a positional argument. That differs from the credential calls, where the vault appears as the named argument `vaultID`. The method also sits one level higher: it is called on `$client->beta->vaults`, not on `$client->beta->vaults->credentials`, and it targets the vault itself.